**Shape of a streamed `citations_delta` event**

A `citations_delta` event in a Claude Messages API stream is a `content_block_delta` with an `index` identifying the content block and a `delta` object. That object has `"type": "citations_delta"` and a `citation` field holding the citation. The event comes between the block's `content_block_start` and `content_block_stop`, alongside `text_delta` deltas that use the same `index`. This abbreviated example carries a `char_location` citation, the type used for plain text:

```sse
event: content_block_delta
data: {"type": "content_block_delta", "index": 0,
       "delta": {"type": "citations_delta",
                 "citation": {
                     "type": "char_location",
                     "cited_text": "...",
                     "document_index": 0,
                     ...
                 }}}
```